# Troubleshooting: Settings and Activity Records Do Not Match in the Claude Compliance API

**What you see.** A report pairs each organization's effective settings with its Activity Feed records by comparing `organization_id` on both sides. No rows match, although both calls returned data for the same organization.

**Background.** The effective-settings endpoint of the Claude Compliance API returns the data-privacy, security, and capability settings actually in force for one organization. It complements the directory endpoints, which list organizations, users, roles, and groups, and it needs a Compliance Access Key with the `read:compliance_org_data` scope.

**Cause.** One field name carries two formats. In the Effective organization settings response, `organization_id` is a bare UUID such as `91012d09-e48b-438e-a489-1bebfd8fa6f9`. On Activity Feed, chat, and project records, `organization_id` names the same organization in the `org_`-prefixed form, which is also what most other Anthropic APIs use. The two strings never compare equal.

**Fix.** Change the activity side of the comparison to `organization_uuid`. All of the following hold an identical value:

- `uuid` from the List organizations endpoint, the canonical identifier for downstream lookups
- `{org_uuid}` in the path of per-organization endpoints
- `organization_uuid` on Activity Feed, chat, project, and session records
- `organization_id` in the effective-settings response

**Related cleanup.** If the same report reads chat or project records, stop using `organization_id` there as well. The field is deprecated on those two record types, and `organization_uuid` is its replacement.